# Support Thread: "Do I Have to Flatten My Skill Folder Before Uploading?"

**Developer:** I wrote a custom Agent Skill for the Claude API. My folder `financial_skill/` contains `SKILL.md`, a helper script and some lookup tables. If I zip the folder itself, `SKILL.md` ends up one level down. Is that a problem?

**Engineer:** That layout is accepted. `SKILL.md` has to sit at the root of the upload or at the top of a single enclosing folder. This command produces the second arrangement:

```bash
zip -r financial_skill.zip financial_skill/
```

Burying `SKILL.md` two folders deep would meet neither option.

**Developer:** Can I skip the zip?

**Engineer:** Yes. You can send individual file objects, and each one is identified by the file name you attach: the `;filename=` suffix in cURL, or the file name arguments in the SDKs. To send a whole directory, use `files_from_dir()` in the Python SDK, `Upload::from_dir()` in the Rust SDK, or `ant apply` in the CLI.

**Developer:** My tables total 34 MB on disk, but the archive is 9 MB. I assumed zipping solved that.

**Engineer:** It doesn't. The total upload must be under 30 MB, and the uncompressed size is what counts. Trim the tables first.

**Developer:** After it's uploaded, is it tied to my session?

**Engineer:** No. A custom Skill belongs to the workspace and isn't scoped to an end user, a conversation or a session. Every API key with access to that workspace can read it, use it and delete it, so check which workspace you're uploading to.